During the last month before a Model Context Protocol specification release, only emergency changes to the specification are allowed. That month ends on release day, which brings publication of the specification along with release notes and readiness guidance. The restriction that takes effect 1 month ahead of release is the hard freeze, a milestone of SEP-3398, the MCP release cycle proposal accepted 2026-10-14.